**Shortest working typewriter demo with Claude Opus 5.6?**

*Giving a five-minute demo tomorrow. I need words appearing in the terminal as Claude writes them. TypeScript, no frills.*

Call `client.messages.stream` from the Claude API TypeScript SDK and iterate over what it returns:

```typescript
import Anthropic from "@anthropic-ai/sdk";

const client = new Anthropic();

const stream = client.messages.stream({
  model: "claude-opus-5-6",
  max_tokens: 64000,
  messages: [{ role: "user", content: "Write a story" }],
});

for await (const event of stream) {
  if (
    event.type === "content_block_delta" &&
    event.delta.type === "text_delta"
  ) {
    process.stdout.write(event.delta.text);
  }
}
```

The stream yields several kinds of events, so the `if` needs both checks. A `content_block_delta` is an incremental piece of content, and the ones whose `delta.type` is `text_delta` hold the reply text in `event.delta.text`.